Where an agent's tools execute is a choice in Claude Managed Agents, and there are two options. Anthropic's infrastructure can run the container in which bash commands, file operations and code are carried out, or tool execution can be shifted onto the developer's own infrastructure. The environment resource records the decision in its `config.type` field: `"self_hosted"` selects the developer's side, and `"cloud"` selects Anthropic's.